No scraped web copy and authoritative primary sources only: that is the sourcing policy one legal database plugin for Claude states for itself. The plugin is Legal Data Hunter, and the statement appears in its listing in the Claude marketplace, next to its claim of ingesting documents directly from official registries.